`oldestQueuedAt` in Java and PHP, `OldestQueuedAt` in C# and Go, and `oldest_queued_at` elsewhere all name one field of the self-hosted Claude Managed Agents queue statistics (beta). It holds the timestamp of the oldest item still in the queue, whether that item awaits a claim or was claimed and not yet acknowledged, and it shows how long the item has waited. When no such item exists, the value is `null`: `None` in Python and Rust, `nil` in Ruby, `Optional.empty()` in Java and `""` in Go.